An administrator tidied up the company's Claude settings on Friday. On Monday, contractor Yuki finds that Claude has dropped her open GitHub pull request, and nothing in her code explains it.

PR Steward, the Claude Code feature that works on pull requests, left the reason: `Claude PR Steward stopped watching this pull request because your organization's PR Steward settings no longer cover it`. An Owner or Claude Ship admin turned off PR Steward, removed the repository, or removed the author.

The order of the fix matters. First Yuki asks an Owner or Claude Ship admin of the Claude organization to change the settings back. After they do, she adds the `claude-pr-steward-watching` label to the pull request or comments `@claude steward`.